Trail signs for a regional park system are proofread by an agent. At first it worked through big batches alone, so a developer added "always use a workflow run" to its instructions. Now a request to fix one sign brings in extra agents.

Both versions miss how dynamic workflows in Claude Managed Agents (beta) are meant to be prompted. Enabling `workflows` gives the agent the ability to start runs, which spread work across many agents, but the system prompt always needs a line saying when to start one. That line must never say "always use a workflow run", because every agent in a run uses tokens. It limits runs to the tasks that need them:

```text
You proofread trail signs. When you're asked to check more than a few signs, start a workflow run that reads them in parallel and combines the findings. Check one or two signs yourself, without a run.
```